**Reading Plugin installation settings in a linked child organization**

A Claude Enterprise parent organization can read a child organization's Plugin installation settings through the Claude API with a key created for all of its linked organizations and scoped `read:org_audit` or `read:compliance_org_data`. The child is identified by UUID or by `org_`-prefixed ID. Values in neither format get a 400, while an organization outside the parent's children, or one lacking the Plugins API, gets a 404. On List Plugin Installation Settings, the query parameter that carries this identifier is `organization_id`.